# Timeline: the closing stages of an ip-legal cold-start interview

These are the later steps that the cold-start-interview skill, in the ip-legal plugin of Anthropic's claude-for-legal repository, sets out for Claude.

**During Part 5 (Escalation).** Claude asks which channel the team uses to escalate (Slack, email, a ticket, a standing meeting) and which turnaround is realistic (same day, 24 hours, end of week). The result goes under `## Enforcement posture`, not a separate heading, and clearance, freedom-to-operate (FTO) and open-source (OSS) skills will route findings by it.

**Writing.** Following the template at `${CLAUDE_PLUGIN_ROOT}/CLAUDE.md`, Claude writes `~/.claude/plugins/config/claude-for-legal/ip-legal/CLAUDE.md`. If a portfolio export was shared, it seeds `portfolio.yaml` in the same directory with the registrations.

**Showing capabilities.** If the user wants it, Claude lists six commands: `/ip-legal:clearance` for a trademark knock-out search with a confidence call, `/ip-legal:infringement-triage` for take-down vs. cease-and-desist vs. monitor, `/ip-legal:fto-triage` for FTO analysis, `/ip-legal:cease-desist` for drafting a takedown or cease-and-desist with escalation routing, `/ip-legal:oss-review` for license obligations, and `/ip-legal:portfolio` for trademark and patent renewal status.

**Review.** Claude shows a summary, not the whole file, and asks what it got wrong. It proposes starter skills matched to the user's complaints: cease-and-desist for slow enforcement, the portfolio tracker with everything due in the next 90 days for renewals that sneak up, and OSS compliance for messy open source. It then offers a test clearance on a proposed mark.

**Afterward.** The user can edit the plain text profile, run `/ip-legal:cold-start-interview --redo` for a full re-interview, or run `/ip-legal:cold-start-interview --check-integrations` to re-check connections. The skill says enforcement posture, jurisdiction footprint and watched marks change most often.